When a film shoot wraps, its production coordinator wants Claude's data for the crew's Slack channel cleared, but the crew still wants to scroll back through their own messages. She asks what would be lost.

The Claude Tag Remove Slack Channel endpoint, a beta part of the Claude API, does this removal:

```
DELETE /v1/organizations/claude_tag/slack_channels/{id}
```

Deletion happens in two stages. The channel's stored settings and its Bundle Targets are deleted at once. Afterward, in the background, the channel's sessions and their transcripts, its memory, its routines and the artifacts published from it are deleted too. None of this can be restored, so she should be sure nobody still needs those transcripts or artifacts before the request is sent. The crew's wish is safe: the channel in Slack and its messages are left unchanged.